**How should the indentation look when I give `ant messages create` a response schema in a heredoc?**

Indent `format:` under `output_config:`, then put `type: json_schema` and `schema:` one level below `format:`. This is how the `ant` CLI sends a JSON outputs request, which makes Claude's response follow your schema:

```bash
ant messages create <<'YAML'
model: claude-opus-5-6
max_tokens: 1024
messages:
  - role: user
    content: >-
      Extract the key information from this email: John Smith
      wants to schedule a demo for next Tuesday at 2pm.
output_config:
  format:
    type: json_schema
    schema:
      type: object
      properties:
        name: {type: string}
        demo_requested: {type: boolean}
      required: [name, demo_requested]
      additionalProperties: false
YAML
```

Each property fits on one line, as in `name: {type: string}`. The `required` list and `additionalProperties: false` line up with `properties`. The JSON comes back in the response's text content block.